**Q: One of our engineers needs far more Claude Code headroom than everyone else. If I make her unlimited, can she really spend without any cap?**

Not necessarily. On Team and seat-based Enterprise plans, Owners and Primary Owners can set an individual monthly limit on usage credits, the paid usage beyond a seat's included limit. Find Spend limits by user, click the "..." button next to the member, and choose "Edit limit". Enter an amount and click "Set limit".

Selecting "Set to unlimited" instead removes that member's personal monthly limit only. She'll still be bound by any organization-wide or seat-level spend limits in place.